**Security hardening of workflows in claude-code-action**

The anthropics/claude-code-action repository runs its workflow jobs that call Claude with three protections. The first is the egress-firewall runner, a GitHub-hosted runner that filters the job's outbound network traffic:

```yaml
runs-on: ubuntu-24.04-firewall
```

The second is a network allow list in `.github/egress-firewall.yaml`, naming the hosts those jobs may reach besides any that GitHub's firewall allows by default. Its `mode: enforce` setting is what makes the firewall block the rest. The third is auto permission mode: every step that runs the Claude Code action passes `--permission-mode auto` in `claude_args`.